A student in an immigration clinic has a clean-looking client letter on screen and wants to email it before class. He asks himself whether anything must happen first.

The letter came from the `status` skill of the legal-clinic plugin in Anthropic's anthropics/claude-for-legal repository, and that skill treats sending a client status update as a consequential action. The gate is the supervision workflow in the `## Supervision style` section of `~/.claude/plugins/config/claude-for-legal/legal-clinic/CLAUDE.md`. It is reinforced by the Part 0 role check, which confirms that a licensed supervising attorney owns the setup.

Two things need confirming before he sends. First, the draft must have been reviewed per the supervision protocol, whether that is queue, flag or lighter-touch. Second, all internal review labels, such as `[AI-ASSISTED DRAFT]` and `[VERIFY]`, must be removed from the client's copy, since they are meant for review inside the clinic and not for the client.